`student_materials` is a document that Anthropic's `k12-lesson-plan-creation` skill (repository anthropics/k12-teacher-skills) tells Claude to always emit for social studies, next to `lesson_plan` and `observation_template`, since these inquiry lessons always have written analysis questions. When sources are registered, Claude also includes `id: "source_packet"`, which has one `from_shared` (a pull from the `shared` object) per source and a one-line "Read these with the worksheet" note. The student worksheet opens with "See your Source Packet for Source A and Source B."